**SDK Key and API Key in the Zoom Cobrowse SDK**

The SDK Key is the Zoom Cobrowse SDK credential that appears in the CDN URL and in the `app_key` claim of the JWT, the token fetched from the developer's server to start or join a session:

```
app_key: "SDK_KEY"
```

The API Key serves a different purpose. It is used only for REST API calls, which are optional, and it has no place in the JWT. The `zoom-cobrowse-sdk` skill, part of the partner-built Zoom plugin in anthropics/knowledge-work-plugins, lists putting the API Key in `app_key` instead of the SDK Key as a common mistake.